For reporting on TikTok advertising from Claude, the tool name to know is `report_integrated_get`. It is listed alongside `custom_conversion_list_get`, `pixel_list_get` and a group of three tools whose names start with `app_`:

```
app_info_get
app_list_get
app_optimization_event_get
```

All six are among the 24 tools shown on the Claude marketplace page for TikTok for Business, the plugin for creating, managing and analyzing TikTok ad campaigns.